Background compaction, the beta feature that summarizes a conversation while it continues, supports 18 models on the Claude API:

- Fable: `claude-fable-5-2`, `claude-fable-5-1`, `claude-fable-5`
- Mythos: `claude-mythos-5-2`, `claude-mythos-5-1`, `claude-mythos-5`, `claude-mythos-preview`
- Opus: `claude-opus-5-6`, `claude-opus-5-5`, `claude-opus-5`, `claude-opus-4-8`, `claude-opus-4-7`, `claude-opus-4-6`
- Sonnet: `claude-sonnet-5-6`, `claude-sonnet-5-5`, `claude-sonnet-5`, `claude-sonnet-4-6`
- Haiku: `claude-haiku-5-5`

The model list can be shorter on other platforms. The Amazon Bedrock list, for instance, omits Claude Opus 5.6, while the `bedrock-runtime` list includes it.